**Do these two MCP URLs name one server or two?**

To Claude Code, `https://example.com/mcp` and `https://EXAMPLE.com:443/mcp/` are one Model Context Protocol (MCP) server address, since they vary only in host case, the default `https` port and a trailing slash. Scheme case is ignored too. Change the path, query string or userinfo, or use a non-default port, and Claude Code sees two servers. These are the rules for the same endpoint, applied when checking plugin servers and claude.ai connectors for duplicates.